**Questions about `egressProxyPacUrl` in Claude Desktop on 3P**

*Who actually runs the script?*
The key (Claude Desktop 1.44121.1 or later) holds an `http://` or `https://` URL to a PAC, or proxy auto-configuration, script. The app consults it on every request. On macOS and Windows the sandboxed shell, which executes the agent's commands, evaluates its own copy per request. The agent, meaning the Claude Code engine, just receives whichever single proxy the script gives for the inference endpoint.

*I changed the URL. Why is nothing different?*
Claude Desktop reads this key and `egressProxyUrl` once, when it launches. Quit the app and reopen it.

*Why do shell commands skip the proxy while the app uses it?*
The shell's copy arrives through its own download when the sandbox starts. If that fetch fails or brings back something else, such as a sign-in page, the shell connects directly. For a pinned script the fetch is repeated only at the next sandbox start, so once the script is reachable, quit and reopen Claude Desktop on the affected machine.

*Why can't users sign in to the local Microsoft 365 connector?*
The script may be sending one of the connector's hosts to a proxy that blocks it or requires a sign-in, and requests to that host can then fail. The same cause can stop Claude from reading some files. One fix is to let that host through the proxy without a sign-in. The other applies only if your firewall allows direct connections to Microsoft: have the script answer `DIRECT` for the affected host and for the Microsoft Graph host, and restart Claude Desktop afterward.